On Friday evening, a museum's digitization job paused when it hit its spending cap. The developer came back on Monday to raise the cap and found the job already over. The job was a workflow run in Claude Managed Agents (beta): with dynamic workflows, the agent starts a run to handle work with many pieces, here catalog entries.

Each run has a lifetime of 24 hours by default, and a pause might not stop that time from passing. A run that outlives its lifetime ends with `result.error.type: "timeout_error"`, so a run left paused over a weekend can end this way. The developer should check for that error type and deal with pauses promptly, for example by raising or removing the session budget. Client code can't set the lifetime. The agent itself can give a run a shorter one.